**Q: When exactly do we pay for Slack DMs to Claude from staff without Claude accounts?**

A Claude Tag DM from a member without a Claude account bills to your organization only when all of these hold:

- The Slack workspace is paired to your Claude organization.
- The toggle restricting who can use Claude is off (default).
- **Allow direct messages** is on (default).
- Claude is on for the workspace: **Enable Claude Tag in this workspace** is on, or the workspace follows **Respond in all channels** on the **Slack** page and that is on. Where the **Slack** page has the single **Respond in channels** switch instead, that switch is on.
- The person is a full workspace member, not a Slack guest.

Otherwise Claude doesn't act on the DM, and nothing bills to you.